**I'm reviewing the hooks module of Claude Code's `diff` mod. For which tools does it query the engine's checks, and what does it pull from engine state?**

It calls `$.tool.check` for three tools: `Read`, `Grep` and `Glob`. From engine state it takes one thing, through `$.state.get`: the added folders, which are held in the engine's `rules`. In both calls `$` is the engine object handed to each hook function `($, e, next)`. On the related visible behaviour, the `/diff` pane leaves out files under a `Read` deny rule and counts them as read-denied, as the built-in panel does, and it leaves out files whose rules can't be checked and counts them as not shown.